**Predefined agent (Claude Managed Agents)**

A predefined agent, in Claude Managed Agents (beta), is an agent that you have already created and then list in another agent's `multiagent` block. When it receives work, it runs with its own configuration: its model, system prompt, tools, MCP servers, and skills. With the `multiagent_20261001` type (not available on Amazon Bedrock), you list it in `subagents.predefined_agents` for direct delegation or in `workflows.predefined_agents` for use by a workflow.